Settings > Capabilities > Skills is where a Claude user confirms the prerequisite for Skills, the feature that packages instructions and reference files for reuse across conversations. Code execution and file creation must be turned on there. That setting gives Claude both abilities that a Skills workflow relies on: creating a Skill, such as a design skill with a SKILL.md file and supporting references, and using it in later chats.